For members of a Team or Enterprise organization to run Claude Science (beta) in Cowork tasks on their own computers without **Chat and Cowork unified**, they need Claude desktop app 19.28495.1 or newer and the **Claude Science** plugin. They get the plugin through **Plugins** or **Customize** in the sidebar if an Owner hasn't installed it. **Members' computers** must be on, which the Owner verifies once set-up ends, and any custom role requires **Local code execution** too. Set-up itself begins with **Set up** under **Organization settings > Claude Science**, where a question about location, if shown, is answered with **In Cowork only** followed by **Continue**.